A Zoom Video SDK React Native app that behaves inconsistently after an update points to a version mismatch between the wrapper and the native SDK. Media state that gets stuck has different suspects: event listeners that were bound wrongly or in the wrong order, or a problem with permissions or devices. Both diagnoses come from the partner-built Zoom plugin for Claude, which lists them in the "Fast Decision Tree" of its Video SDK React Native 5-Minute Preflight Runbook.